Farah's Claude Code mod, an add-on with hooks, should flash a brief notice when her build ends. She never sees it in her interactive terminal session, and she can't tell whether the code even ran.

That notice is a toast, raised with `$.ui.toast`, and the debug log records the call. She starts the session with `claude --debug` and looks for a line holding the mod's name and the toast's text:

```text
$.ui.toast (first-mod): build finished
```

If that line is there, the call ran and the cause is something else, such as a pane holding toasts. If it's missing, she looks for a line saying why Claude Code refused the call:

```text
first-mod: $.ui.toast dropped: timeoutMs is a whole number of ms, 1 to 60000
```

In this example, the fix is a `timeoutMs` that is a whole number from 1 to 60000.